Earlier delivery of questionnaires and data requests, written in language that is consistent and sourced, is one result Anthropic claims for investor relations teams that work with Claude. In-house production of decks and factsheets is the other. Both are given as the outcome of the back-office investor relations use cases in Anthropic's guide "The AI investment firm."